**Q: Uploads to the Claude Files API are failing with a quota error. If I delete some files and try again, should that sort it out?**

Yes, that is the documented fix. The Claude Files API returns HTTP status 400 with `error_code: "storage_quota_exceeded"` when the organization's file storage quota is exhausted. The limit belongs to the organization, and the remedy has two steps in order: delete files to free up space, then retry the upload.

```
DELETE /v1/files/{file_id}    # free up space
POST   /v1/files              # retry the upload
```

In the first line, `{file_id}` stands for the identifier of a file you are removing.